`builtinBrowserClientCertificateHosts` lists the sites that receive a client certificate in Claude Desktop's built-in browser and preview panes. It was added for third-party (3P) deployments in v5.11492.0 (2026-11-12). Behind a proxy that asks for a certificate on every site, the value to use is `*`. Only machine-wide device management can set this key. On Linux, or when it would be the only key in a Windows policy, add it after updating the app.